**What does Windsurf actually use Claude for? I keep seeing the two names together.**

Windsurf uses Claude to power two things. One is its AI-native IDE, short for Integrated Development Environment, the application in which developers write and work on code. The other is Cascade, an AI agent that serves as an intelligent coding partner and helps developers write better code faster. Anthropic's customer case study describes Windsurf as a leading AI coding platform whose product combines a modern IDE with Cascade, and it credits Claude with powering reasoning and planning capabilities in the Cascade agent.